**Fetching the next page only when the application asks (Java)**

A command-line tool might show one page of message batches and stop after a few pages rather than read the whole list. That calls for control over the moment each page is requested from the Claude API. The Anthropic Java SDK gives this control through manual pagination: `items()` for the entries in hand, `hasNextPage()` to test for more, and `nextPage()` to make the request. This version stops after three pages.

```java
BatchListPage page = client.messages().batches().list();
int pagesShown = 0;
while (true) {
    for (MessageBatch batch : page.items()) {
        System.out.println(batch);
    }
    pagesShown++;
    if (pagesShown == 3 || !page.hasNextPage()) {
        break;
    }
    page = page.nextPage();
}
```